**`organization_mcp_servers_disabled` and the way forward**

`organization_mcp_servers_disabled` points to an organization setting. The Messages API fails with this code when a request includes `mcp_servers`, the parameter of the beta MCP connector, while **Allow access to the MCP connector** is turned off in the Claude Console. Model Context Protocol (MCP) tools remain usable by another route: run your own MCP client and use the Anthropic SDK's client-side MCP helpers, which convert MCP types into Claude API types. Those helpers exist for Python, TypeScript, C#, Go, Java, PHP and Ruby, but not for Rust.